**Q: I made several quick edits to the same person in our identity provider, then hit Sync in Claude Enterprise while those were presumably still being processed. Which edit wins, and is it safe to call it done?**

The most recent one wins. If you trigger a manual SCIM sync in a Claude Enterprise organization while background changes are processing, the organization takes the most recent change for each member or group. Background changes are the update events from WorkOS, the integration with your identity provider, that your organization processes in a queue.

You may not be finished yet. When multiple changes are queued for the same member or group, as in your case, you may need to resync again to make sure everything applies correctly.